Partners at a small architecture-software firm disagree about their encryption key. One wants any workspace in their AWS account to be able to use it, and the other wants only the drafting and estimating workspaces.

The key policy for customer-managed encryption keys (CMEK) on Claude Platform on AWS supports either choice through the condition on its encrypt-and-decrypt statement.

For every workspace in the account, delete the `StringEquals` entry and keep `ArnLike`:

```json
"Condition": {
  "ArnLike": {
    "aws:SourceArn": "arn:aws:aws-external-anthropic:*:<AWS_ACCOUNT_ID>:workspace/*"
  }
}
```

To limit encryption and decryption to chosen workspaces, as the sample policy does, keep both entries and list each workspace's compartment ID:

```json
"StringEquals": {
  "kms:EncryptionContext:anthropic:compartment_uuid": [
    "<DRAFTING_COMPARTMENT_UUID>",
    "<ESTIMATING_COMPARTMENT_UUID>"
  ]
}
```

That list must include every workspace the key is already attached to.